One early run of the Claude Code Migration Kit went from start to finish without any guardrails, and nothing flagged it, because the settings file had never been installed. Letting the translation loop run a cheap typechecker is meant to be done by removing only the typecheck denies, at the sign-off gate, from a file that is already in place. That file is `.claude/settings.json`, and the edit is what the kit calls dissolving Step 4 (Compile) into Step 3, so installation has to come before it.